Developers whose organization already runs Claude Code and Cowork under the earlier (local mode) HIPAA configuration lose no local work from the switch itself. The existing cleanup on their computers, which can permanently remove work after 30 idle days or after the period an administrator or developer set, keeps going as before. This describes the move from the earlier configuration to the unified HIPAA configuration, a Claude Enterprise organization setting.